# The tool span name `anthropic.tool_use bash`

`anthropic.tool_use bash` is an example of how OpenTelemetry tool spans are named in Claude API and Anthropic SDK tracing. The name has three pieces in order: a fixed name (here `anthropic.tool_use`), one space, and the name of the tool (here `bash`). This pattern is separate from the one for request spans, which take their name from the request's API method.